No fee is charged for a seat in the room, and no fee is charged for the livestream either. Anthropic states this about its one-day developer events in San Francisco, London and Tokyo, where in-person attendance and livestream access are both free. The series to which this pricing applies is Code with Claude.